**Log files and content capture checks for the OpenTelemetry export**

Storing logs in files and checking content capture on a device are two options for an organization that exports telemetry from Claude Desktop on third-party (3P) to its own OpenTelemetry collector. The first keeps the exported logs as files. The second is a check, made on a device, of content capture, the part of the export that sends content only to the configured `otlpEndpoint`.